**Prompt engineering: adaptation without retraining**

Prompt engineering lets a model be adapted to a domain by placing domain-specific context in the prompt, with no retraining of the model. The evaluation set of the Claude Cookbook guide on retrieval augmented generation (RAG), published July 2, 2024 and written for Claude 3-era models, names this as a key advantage of the technique. In that set, each question has a reference answer, and ease of adaptation through contextual prompts is the point the reference gives.